**Q: I love Remote Control, but my phone buzzes with permission prompts while I'm sitting right at my computer. Can Claude Code skip those pushes when I'm at my desk?**

Yes, with a presence file. Set the environment variable `CLAUDE_CLIENT_PRESENCE_FILE` to the path of a file that an external tool, such as a screen-lock listener, creates when you unlock your screen and deletes when you lock it. While that file exists, Claude Code skips Remote Control mobile push notifications for permission prompts and questions.

```bash
export CLAUDE_CLIENT_PRESENCE_FILE="/home/you/.present"
claude
```

Creating and deleting the file is the external tool's job. The skipping does not apply in server mode, and the variable requires Claude Code v2.1.181 or later.